A circuit-board inspection tool uploads high-resolution photos, asks Claude to box each bad solder joint, and multiplies the returned numbers to draw boxes on the original image. Since the move to Claude Haiku 5.5, the boxes sit off target, yet the logs are clean.

The rescaling math still assumes Claude Haiku 4.5's image limits. Images above a model's limits are downscaled, and the limits differ:

| Model | Image tier | Long edge | Visual tokens |
| --- | --- | --- | --- |
| Claude Haiku 4.5 and earlier Haiku | Standard | 1,568 pixels | 1,568 |
| Claude Haiku 5.5 | High-resolution | 2,576 pixels | 4,784 |

Code that rescales point or bounding-box coordinates has to use Claude Haiku 5.5's long-edge and visual-token limits once it calls that model. Any other limits can make the coordinates wrong, and no error is raised to flag it, which explains the clean logs.